One effort increase can be roughly free in one setup and cost extra in another. If Claude Sonnet 5.5 is told in the prompt to produce JSON for a multistep task, it often works the problem out in visible text; going above `high` with adaptive thinking shifts that working into thinking, so totals barely move and the JSON almost always arrives alone. With structured outputs, the same step up uses more output tokens than `high`. The level in both cases is `xhigh`.